**How do I add two extra middleware for a single call in Python, and where do they land relative to what the client already has?**

Hand them to `with_middleware()` one argument at a time. In the Anthropic Python SDK this differs from the constructor, which expects a list:

```python
client = Anthropic(middleware=[first, second])      # list
copy = client.with_middleware(third, fourth)        # separate arguments
```

All four names stand for middleware functions, meaning code that intercepts requests and responses. In the copy that `with_middleware()` returns, the client's own middleware comes first and the added middleware comes last, so `first` and `second` wrap `third` and `fourth`. The copy uses the same HTTP client as `client`, so leave it unclosed.